**Mantle-format IDs and the Invoke API: fixing a `400` without a gateway**

A Mantle-format ID is a model ID in the format of Amazon Bedrock's Mantle endpoint. When Claude Code connects without a gateway and Mantle returns a `400` naming the model ID, one fix is to use a Mantle-format ID that Mantle serves. The other fix is to run Mantle alongside the Amazon Bedrock Invoke API, so that IDs in other formats go to that API. These two options apply only when no gateway is involved.